**Q: Is there a way to get Claude working with our Zoho People data?**

Yes. Zoho People has a listing on the Claude Marketplace, where it appears as an MCP connector called the Zoho People MCP Server. The listing describes it as a server that "lets AI assistants access and manage employee and HR data using natural language." An assistant such as Claude can therefore be asked about HR data in ordinary sentences, and the connector gives the assistant its route to the employee and HR data held in Zoho People. The connector covers both sides of the work, accessing the data and managing it. The marketplace page for Zoho People carries an "Add to Claude" link for adding the connector.